**Q: I've just added TechWolf's Content Studio plugin and I'm honestly a bit lost. There are several skills and I can't tell which one I'm supposed to begin with. Any pointers?**

Begin with the skill named `content-studio`. The plugin's listing on the Claude marketplace calls it the entry point for the TechWolf content-studio plugin, and it gives three uses for it. You can use it to understand the workflow, to pick the right content skill, or to start setup for a new author or repository.

The second use fits your situation. Content Studio has separate skills for different jobs, such as `write-blog-post`, `write-linkedin-post` and `write-opinion`, and choosing among the content skills is one of the things `content-studio` is there for.